# Glossary of Session Budget Terms in Claude Managed Agents

These terms appear in raw HTTP requests to Claude Managed Agents under the beta header `managed-agents-2026-04-01`.

**Budget.** An optional object on a session that sets a hard limit on spending. It can be attached only when the session is created. One structure serves for creation and for later changes:

```json
"budget": {
  "type": "limit",
  "max_list_cost": { "amount": "2500", "currency": "USD" }
}
```

**`max_list_cost`.** The cap itself, made of an `amount` and a `currency`. The cap is list-priced, and `USD` is the only currency.

**Minor units.** The unit of `amount`, which means cents. The value travels as an integer inside a string, so twenty-five dollars is `"2500"` and forty dollars is `"4000"`.

**Consumed list cost.** What the session has spent so far at list prices. It acts as the floor for any update: a cap may be moved up or down, provided the new `max_list_cost` stays above this figure.

**`budget_reached`.** The point at which a session's work pauses because it has hit the cap.

**Update.** A `POST` to `https://api.anthropic.com/v1/sessions/$SESSION_ID` that carries a new `budget`. When the update is accepted, work paused at `budget_reached` resumes. This body moves the cap to $40.00:

```json
{ "budget": { "type": "limit", "max_list_cost": { "amount": "4000", "currency": "USD" } } }
```

**Removal.** Posting `{ "budget": null }` to the same session URL. It is one-way: a removed budget can never be re-added.